**Q: A member's custom role permissions in Claude Enterprise suddenly stopped working, and the audit log shows nothing. We use SCIM. What happened?**

If your provisioning mode is SCIM directory sync with group mappings enabled, the sync probably reset their role. In that setup, your identity provider (IdP) group-to-role mapping decides each member's role, not the Members page. A "Custom" role set before mappings were enabled, or set any other way, works until the next full sync, which recalculates it and returns the member to the mapped role. The audit log doesn't record that reversion. To make "Custom" persist, add the member to an IdP group mapped to the "Custom" role in Organization settings > Organization and access, then run a sync.